**`next nxt.call(req) unless ...`: the guard line in a Ruby key middleware**

`next nxt.call(req) unless ...` passes a request along untouched when it isn't carrying the Claude API key. This matters in the Anthropic Ruby SDK on API version `2026-10-21`, which drops `Authorization`, and with it the key, when following a redirect to another origin. Going from `http` to `https` on the same host counts.

```ruby
send_x_api_key = lambda do |req, nxt|
  next nxt.call(req) unless req.headers["authorization"] == "Bearer #{api_key}"
  nxt.call(req.with(headers: {**req.headers.except("authorization"), "x-api-key" => api_key}))
end

client = Anthropic::Client.new(api_key: api_key, middleware: send_x_api_key)
```